To read the text of a page that Claude fetched through the Claude API's web fetch server tool, follow the path `content` → `content` → `source` → `data` inside the result block. The outer `content` has type `web_fetch_result` and gives the `url`. The inner `content` is a `document` whose `source` has type `text` and media type `text/plain`. The block that wraps all of this is `web_fetch_tool_result`:

```json
{"type": "web_fetch_tool_result", "tool_use_id": "srvtoolu_...",
 "content": {"type": "web_fetch_result", "url": "...",
   "content": {"type": "document",
     "source": {"type": "text", "media_type": "text/plain", "data": "..."}}}}
```